A grant writer opened her project in Claude Desktop and looked for the toggle she used to pick between a quick conversation and a longer task. It was gone, and she wasn't sure what would happen when she pressed send.

Her organization runs a third-party (3P) deployment under Unified Claude. There, Claude Desktop v4.16336.0 (2026-11-03) removed the Chat and Cowork switch from a project's page, so she no longer makes that choice on the page.

What a message starts now depends on the computer. Sent from the project's page, it starts a Cowork task. On a computer that can't run Cowork, it starts a chat instead. If her office desktop runs Cowork and her old laptop can't, the same message begins a Cowork task on the first and a chat on the second.